**Who removes a session's transcript?**

The developer does. A transcript from an agent session remains stored until it is explicitly deleted, since each session is a resource that keeps state. Zero data retention (ZDR) doesn't change this in the general case: eligibility is limited to self-hosted Managed Agents under Legacy ZDR, and other setups fall outside it. These terms apply to Claude Managed Agents, which is in beta under the header `managed-agents-2026-04-01`.